**Q: My guess is the S&P Global funding-digest slide gets some gradients and accent bars so it looks polished. Is that right?**

No. The funding-digest skill in the S&P Global plugin (anthropics/financial-services repository) prescribes a minimal, monochrome-first design. The slide is meant to feel like a high-end financial brief, with black, white and gray dominating. Color is permitted in two cases only. One is where it carries meaning, such as a red indicator for a down round (a round priced below the prior valuation) or a green indicator for a standout metric. The other is where a reader would naturally expect it, which means company logos. Purely decorative color, including background fills, accent bars and gradient effects, is never to be used.